The Zoho People MCP connector on the Claude Marketplace, which gives AI assistants natural-language access to employee and HR data, exposes four tools. Its listing names them as follows:

```
ZohoMCP_executeTool
ZohoMCP_getFeatures
ZohoMCP_getSchema
ZohoMCP_listTools
```

Each of the four names begins with the prefix `ZohoMCP_`, and the listing presents them together under the heading "Tools".